Moderators of an online game use an agent to triage player reports. One turn ends abruptly, and the backend, still fetching chat logs for the agent, later posts answers that change nothing.

The agent runs on Claude Managed Agents (beta, header `managed-agents-2026-04-01`) with async tools, in which scripts make the tool calls. The turn ended with a `session.error` event caused by an Anthropic safety check. After most stops, scripts stay open and keep working. This error isn't a stop: the server ends the thread's scripts and closes their calls. For a custom tool, closing means a `user.custom_tool_result` event with `is_error` set to `true`, and an answer to a closed call has no effect on it. The backend should abandon those fetches. In a self-hosted sandbox, a worker can still run a closed call, so closure can't be relied on to prevent an action there.